**Our Windows status line is a `.ps1` file, and Claude Desktop's `main.log` says it ended with exit code 1. We lock down PowerShell with Group Policy. Are the two related?**

They may well be. On Windows, a `.ps1` status line script that an execution policy blocks ends with code 1, and Claude Desktop on third-party (3P) hides the line for any nonzero code. The fix depends on your policy. If Group Policy permits only signed scripts, sign the `.ps1` file with a certificate that each device trusts, and add that certificate to every device's Trusted Publishers store. If Group Policy turns scripts off, switch the status line program to a `.cmd` or `.exe` file. Restart Claude Desktop afterward and search `main.log` for `sessionStatusLine` again.